"Research taste" is the quality that sets Claude Fable apart for Jane Street, the global trading firm. Anthropic's case study on the firm defines the term as the judgment to pursue reasonable strategies and produce thoughtful work. It goes on to say that Jane Street's agents check their own work, take on more complex projects and stay focused on long-term goals.